Authentication for one of Anthropic's production services would have broken if a routine-looking, one-line change had gone through. Anthropic, recounting the case in March 2026, called it a failure mode that is easy to read past in the diff but obvious once pointed out. The engineer said they would have missed it alone. The fix came before merge, after the change was marked critical by Claude Code's Code Review.